**TTFT is just the total response time, isn't it?**

No. TTFT stands for time to first token, and its clock stops much earlier. It starts when your prompt is sent and ends when the model generates the first token of its response, so the rest of the answer isn't counted.

The metric is particularly relevant when you use streaming on the Claude API, the feature in which the model begins sending its response before the full output is complete. In a writing assistant that streams a long draft, for example, TTFT reflects how soon the model produces something to display. If your goal is an experience that feels responsive to users, this is a number to watch.